**Where the Zoom WebSocket endpoint URL comes from**

The endpoint URL for receiving Zoom events over a WebSocket is generated when you save an Event Subscription. To reach that point, open your Server-to-Server OAuth app and navigate to Feature → Event Subscriptions, then add a new subscription. Before saving, set its method type to WebSockets and pick the events you want, such as `meeting.started` or `meeting.created`. This is the procedure the Zoom plugin for Claude gives, in `setup-zoom-websockets`, for enabling a WebSocket subscription.